Lena publishes a small Claude Code plugin that runs a Python check script through a hook. A user wrote in to say the script wasn't running and that Claude Code showed `Stop hook needs quotes around a path with a space (check.py)`. Lena was about to advise him to rename his folders so that none contained a space.

The fix belongs in her hook. It is an `asyncRewake` hook in shell form, and its `command` puts an unquoted path placeholder after `python3`, so the script doesn't run when the resolved path has a space. She should find the hook that runs the script named in the notification and wrap the path in double quotes. In a JSON file the inner quotes are escaped with backslashes:

```json
"command": "python3 \"${CLAUDE_PLUGIN_ROOT}/hooks/check.py\""
```

The quotes enclose the whole path, from the `${CLAUDE_PLUGIN_ROOT}` placeholder through the script's file name.